A field technician named Owen has come back from a client site with a pocket full of receipts and no idea how to get reimbursed. His company uses Anthropic's human-resources plugin, but he can't remember the exact way to ask it.

He has two options. The plugin's policy-lookup skill is invoked as a slash command of the form `/policy-lookup $ARGUMENTS`, where the argument is a policy topic such as PTO, benefits, travel or expenses:

```
/policy-lookup expenses
```

He can also skip the command and ask an ordinary question. The skill lists trigger phrases including "what's our PTO policy", "can I work remotely from another country" and "how do expenses work", and any plain-language question about benefits, travel, leave or handbook rules also sets it off. Owen types "how do expenses work", which matches one of those triggers word for word.